To tell whether two revisions of a note hold the same text, Achieng Fraser's sync tool downloads every revision in full and hashes it locally. She would prefer not to transfer all that text.

The Claude API's beta List Memory Versions endpoint supplies the hash already. Each version's `content_sha256` is a 64-character lowercase hex SHA-256 digest of its content, and `content_size_bytes` gives the size in bytes. Both are populated regardless of the `view` parameter, so the list default `view=basic` includes them. They are `null` when the version's `operation` is `deleted` or when `redacted_at` is set.

The `content` field, the memory's UTF-8 text as of that version, is `null` in those same two cases and also under `view=basic`. Achieng compares digests from a basic listing and requests `view=full` only when she needs the text.